Claude Meetings, announced in beta by Anthropic on November 12, 2026, places Claude in a Google Meet call as a visible participant. Once it has joined, Claude writes the meeting notes and records the action items. Anthropic describes the point of this as freeing the people on the call from that job, so that none of them has to take notes.